**A tool list that does not change mid-conversation**

When a tool connects after a Claude Code conversation has begun, it can be loaded deferred so that the tool list stays identical byte for byte. First-party sessions worked this way, and they also received environment, model and settings details as attachments. The release of September 10, 2026, Claude Code 2.1.268, extended both behaviors to three more providers: Bedrock, Vertex and Foundry.